**Troubleshooting: checking a Claude API federation issuer's registration**

*Situation.* Your organization registered an external OIDC identity provider as a federation issuer in the Claude API, and you suspect that the record does not line up with the provider's JSON Web Tokens (JWTs).

*Fetch the record.* Use the beta Get Federation Issuer endpoint, `GET /v1/organizations/federation_issuers/{federation_issuer_id}`. It requires an OAuth access token with the `org:admin` scope and does not accept Admin API keys.

*Compare the issuer strings.* Put the record's `issuer_url` beside the `iss` claim of a JWT from the provider. An exact match is required. Read both strings character by character, including the ending, because a URL with a trailing slash and the same URL without one are different strings.

*Read the `jwks` object.* An example response shows this shape, with placeholder values:

```json
"jwks": {
  "type": "discovery",
  "ca_cert_pem": "ca_cert_pem",
  "discovery_base": "discovery_base"
}
```

In that example the `type` is `"discovery"`, accompanied by `ca_cert_pem` and `discovery_base`. Check that the values in your record are the ones you meant to register.

*Read the `poll_status` object.* It reports three things:

```json
"poll_status": {
  "consecutive_failures": 0,
  "last_fetched_at": "2019-12-27T18:11:19.117Z",
  "next_poll_at": "2019-12-27T18:11:19.117Z"
}
```

`consecutive_failures` is a number, 0 in this example, while `last_fetched_at` and `next_poll_at` are timestamps. Note all three values along with the two issuer strings when you write up what you found.